Halfway through a shell script, the developer of a ferry-timetable app stops. She wants one day of her team's Claude Code activity, has an admin key, and isn't sure whether the key and the date belong in the URL or somewhere else.

The Claude Code Analytics API, part of the Admin API on the Claude API, separates the two. Query parameters go in the URL of `https://api.anthropic.com/v1/organizations/usage_report/claude_code`: `starting_at` for the day, `limit` for records per page, and `page` for a pagination cursor. The Admin API key travels in the `x-api-key` header, read here from the environment variable `$ANTHROPIC_ADMIN_KEY`, and a second header carries `anthropic-version: 2026-10-21`.

```bash
curl "https://api.anthropic.com/v1/organizations/usage_report/claude_code?\
starting_at=2025-09-08&\
limit=20" \
  -H "anthropic-version: 2026-10-21" \
  -H "x-api-key: $ANTHROPIC_ADMIN_KEY"
```

A key scoped to a single workspace doesn't work in that header.